A travel-booking product uses a lead agent that hands fare lookups to a helper agent. The helper was frozen for a day. The operator plans to bring it back quietly, expecting nothing to happen until someone sends a message.

On a self-hosted Claude Managed Agents server, that expectation is only partly right. After the unpause, each of the helper's own sessions waits for a message or for the answer to an open call. The exception is a session whose workflow run ends, which can start a turn unprompted.

The lead agent is a coordinator, an agent that lists another as a subagent, and its sessions behave differently. A coordinator's session can run the unpaused agent's work at once. The operator should therefore expect fare lookups through the coordinator as soon as `status.type` becomes `active`.